Knowing that one version beat another leaves open the question of why it did. Anthropic's skill-creator skill, which guides Claude through drafting, testing and revising skills, has a specialized subagent for analyzing that question. The instructions for explaining why one version came out ahead are written in `agents/analyzer.md`, one of three subagent files that the skill carries in the claude-plugins-official repository on GitHub.